Switching Claude's file generation on or off from a phone takes a few taps for Free, Pro, Max and Ultra subscribers and users. In Claude for iOS or Android, Settings opens from the side menu through the gear, or through the user's initials or photo. Choosing "Capabilities" there shows the control for the feature, which is the Code execution and file creation toggle.